A firmware team stores its code in a version control system other than git. One engineer wants Claude Code to rename an interface across the whole codebase by splitting the job into parallel pieces, and he assumes that is impossible without git.

The feature he wants is `/batch <instruction>`, a bundled Claude Code skill that decomposes a large change into independent units and runs one background subagent per unit in an isolated worktree. Those worktrees have to come from somewhere, so `/batch` requires one of two things: a git repository, or a `WorktreeCreate` hook that creates the worktrees.

His team takes the second route and sets up a `WorktreeCreate` hook. There is also a version condition: outside a git repository, `/batch` requires Claude Code v2.1.281 or later. With both the hook and that version in place, he can run:

```
/batch rename SensorBus to DeviceBus everywhere
```